Every time Hannah tweaks the instructions in her recipe-summarizing app, she pastes in three recipes, reads Claude's answers, and guesses whether things improved. A fix for one recipe often breaks another, and she has no way to measure it.

The Claude Academy course "Building with the Claude API" addresses both halves of her problem. For writing better instructions, it teaches prompt engineering techniques: XML tag structuring, example-based learning, and clear directive formulation. For measuring results, it teaches how to design and execute prompt evaluation workflows with test dataset generation and automated grading systems. That workflow would replace her three hand-picked recipes with a generated test set and her guesswork with automated grades.

The course's "Prompt engineering techniques" section focuses on prompting strategies, evaluation frameworks, and systematic testing approaches. Hannah should note that the course is marked as retiring soon.